A systems administrator named Tobias pushed a policy meant to stop outside browsing in the Claude Code desktop app, yet a tester could still open external sites in the Browser pane, and a warning had been logged. His deployment script had written the value with quotation marks around it.

That quoting was the cause. For `disableBrowserExternalNavigation`, the only value that takes effect is the JSON Boolean `true`. The desktop app ignores everything else, and a value that isn't a Boolean at all, such as the string `"true"` or the number `1`, produces a logged warning as well. The Boolean `false` is valid and simply leaves external browsing on.

The corrected `managed-settings.json` reads:

```json
{
  "disableBrowserExternalNavigation": true
}
```

With that in place, the desktop app turns off external browsing in the Browser pane for both people and Claude, while localhost previews in the Code tab still work.